**Checking how much a session has spent and how long it ran**

To monitor spend in Claude Managed Agents (beta), read the session object, which carries both the configured `budget` and the consumption so far. Reported cost slightly above `max_list_cost` on a session idle at `budget_reached` is normal: the model request that pushed the total over was allowed to finish first. Running time is not double-counted when several threads are active simultaneously. The cost at public list rates is in `usage.list_cost`, and the running time behind the runtime charge is in `usage.active_seconds`.